**Ctrl+C during `mcpdo tools/call --load`**

Ctrl+C ends an MCP Inspector load run started with `mcpdo tools/call --load`. The daemon launches no further calls and cancels those still in flight, which makes the connection available again immediately. No summary is printed in this case, because the caller has gone. That differs from a CLI run with `--load-workers`, where Ctrl+C still prints the merged summary.